Finding out which in-house skills and plugins developers actually adopt is possible through Claude Code's OpenTelemetry export. As of Anthropic's October 27, 2026 article on costs and ROI on Google Cloud, the latest releases reported usage per skill, plugin, agent and MCP server, in addition to overall usage. The same telemetry gives per-user, per-team and per-model figures for tokens and cost, commits, pull requests, lines of code, sessions and active time. It must be turned on first, and it works from cloud workstations as well as from developer machines.